**"Parse, don't validate" in anthropic-sdk-rust**

"Parse, don't validate" is a rule in Anthropic's anthropic-sdk-rust CLAUDE.md. It allows a runtime type check only where code can't go on without knowing the type, such as an error code that must be a string to dispatch on. The PR description names the real input reaching the check and whether the rest of the SDK checks that value. Being more idiomatic or robust isn't a reason, nor is a review bot's finding. Exempt are `null` checks on optional values, security or permission values, a tool runner parsing tool input into its declared type, and reads into a possibly non-object error body that would otherwise throw.